**Delegation tools (Claude Managed Agents multiagent sessions, beta)**

Delegation tools are what a coordinator agent uses to hand work to subagents in a Claude Managed Agents multiagent session. The coordinator is given them automatically and decides when to use them, so the developer writes no orchestration code. On the client side the pattern does not change: the application creates one session and reads one stream, even while several subagents are working in their own threads.